**Finding daily activity for each chat project in the Claude API**

To see how much activity each chat project had on a particular day, an organization sends a GET request to `/v1/organizations/analytics/apps/chat/projects` on the Claude API. The response is organized per project and covers the day that was asked for. Pagination is cursor-based: the results are split into pages, and a cursor tracks the place between them. Anthropic's Claude API reference lists this endpoint under Projects and names it Get Chat Project Usage.